Writing a temporary file, reopening it, uploading it and deleting it: that's the routine a beekeeping app follows just so its hive readings arrive with a proper name. The data starts out as a Go string, so the trip through the disk is wasted work.

Upload fields in the Anthropic Go SDK accept any `io.Reader`, and the helper `anthropic.File(reader, fileName, contentType)` attaches both a name and a content type to it, in-memory readers included:

```go
fileMetadata, err := client.Files.Upload(context.TODO(), anthropic.FileUploadParams{
	File: anthropic.File(strings.NewReader(`{"hive": 7}`), "hive-7.json", "application/json"),
})
if err != nil {
	panic(err)
}
fmt.Println(fileMetadata.ID)
```

A reader with no `Filename()`, `Name()` or `ContentType()` method, passed without the helper, goes out with an empty name and `application/octet-stream`.